Product descriptions in a handmade-jewelry marketplace keep arriving without their last paragraph, although the Claude API reports no error. The developer had set a small output limit to fit a listing card. A successful Messages API response carries a `stop_reason` field that says why generation ended, and the value `max_tokens` means Claude reached the `max_tokens` limit in the request, so the text is truncated.

```python
import anthropic

client = anthropic.Anthropic()
response = client.messages.create(
    model="claude-opus-5-6",
    max_tokens=60,
    messages=[{"role": "user", "content": "Describe a silver moonstone ring"}],
)
if response.stop_reason == "max_tokens":
    print("Description truncated at the token limit")
```

After this Python check fires, the developer can raise `max_tokens` or make another request to continue the response. Requests that enable Resumable Messages, which are in beta, follow that feature's steps for `max_tokens` instead.